**I've rotated webhook secrets elsewhere and there's usually a window where both keys sign. How long is that window for Inference hooks?**

There isn't one. For Inference hooks in Claude Enterprise, rotating the secret that signs requests to your AI security server is an immediate cutover. No request ever carries signatures from both secrets, so you have no overlap period to plan around.

To rotate, click **Rotate secret** under **Request signing**. The new secret is generated and displayed a single time, so capture it then, and the old one can't be retrieved afterward. In an organization that has no secret yet, that same button is labeled **Generate secret** and creates the first one.